Once a customer reply has been drafted and shown, the user is offered six kinds of further work. Three revise the text: a tone change toward more formal, casual, empathetic or direct, points added or removed, and a shorter or longer length. Three produce something new: a version for another stakeholder, the internal escalation note, and a follow-up message for use if the customer has not responded after a number of days. These offers make up the "Offer Iterations" step of /draft-response in Anthropic's customer-support plugin.